**How to Earn and Share the Completion Badge for AI Fluency for pK–12 Educators**

Educators who take AI Fluency for pK–12 Educators on Claude Academy receive a completion badge by passing the quiz that closes the course. The steps below go from reaching that quiz to sharing the result.

1. **Go to the Course Quiz.** The course finishes with a final quiz, which Claude Academy labels Course Quiz.
2. **Set aside a few minutes.** The listed duration is about 6 minutes, and there are 8 questions to answer.
3. **Score at least 80%.** The passing mark is 80% or higher, so a score of exactly 80% counts as a pass and anything lower does not.
4. **Look for the badge in your account.** After you pass, the completion badge is added to your account, and that is where you can view it.
5. **Share the verifiable link.** From your account you can also share a link to the badge, and that link is verifiable.

The order of these steps matters because the badge depends on the quiz result. Arriving at the Course Quiz is not what adds the badge. It appears in the account once the 8-question quiz has been passed at 80% or above, and viewing and sharing both follow from that point.